**New user here. I keep hearing about "prompt injection" with Claude in Excel. What kinds of files should I actually be wary of?**

Be wary of files that come from outside, such as downloaded templates, vendor files and data imports. A prompt injection is a hidden instruction placed in content that Claude reads, written to trick it into taking actions you didn't intend. Any of these external files can carry one into Claude for Excel, the add-in that lets Claude read and edit your workbook. A budget template you downloaded or a price sheet a supplier emailed both count as external. Use the add-in only with trusted spreadsheets, and review carefully any confirmation it shows before a risky operation.